# Choosing where to look for Claude Tag information

An admin with a question about Claude Tag, the version of Claude that works in Slack channels, has four places to look. The right one depends on the question.

| Question | Where to look | Condition |
| :- | :- | :- |
| How does spend divide across channels or kinds of work? | The analytics page, https://claude.ai/analytics/claude-tag | Shows spend, not messages |
| What scheduled work, memory files, or network events are there? | The **Activity** page in Claude Tag admin settings | Available to Owners; shows no messages |
| What did someone ask Claude in a channel thread? | The Slack thread itself | Readable by everyone in the channel |
| What is in a session's transcript? | The Compliance API | Enterprise plan, with the Compliance API enabled |

**For cost questions,** use analytics. Its two breakdowns are channel and kind of work, and it contains none of the individual messages people sent Claude.

**For questions about scheduled work, memory files, or network events,** an Owner opens **Activity**. That page also leaves out the messages people sent.

**For conversation content,** skip the admin pages, since none of them displays individual messages. Content can be read by two routes. The first is Slack, where any member of a channel can open the threads Claude works in. The second is the Compliance API, which gives an organization access to session transcripts. A session is the working context behind a thread, and its transcript holds what Claude read and said there.

The API route needs both conditions in the table. The organization must be on the Enterprise plan, and the Compliance API must be enabled.